`content-creation` and `campaign-planning` are two skills in Anthropic's Marketing plugin. The `content-creation` skill covers content type templates, writing best practices by channel, SEO fundamentals, headline formulas and CTA (call to action) guidance. The `campaign-planning` skill covers campaign frameworks, channel selection, content calendar creation, budget allocation and success metrics.